The repository that Kwame's test harness runs against has a `.mcp.json` file defining a server called `orders`. For test runs he wants the agent to use a staging version under the same name, and his workaround is a script that rewrites the file before every run.

The TypeScript Agent SDK makes the rewrite unnecessary. When `setMcpServers()` is given a stdio, HTTP or SSE MCP (Model Context Protocol) server that shares its name with one from an MCP installation scope such as `.mcp.json`, the session uses the passed server's tools under that name, not the installation-scope server's. Kwame passes his staging server as `orders`.

The version matters if the harness reloads plugins. Before Claude Code v2.1.305, a plugin reload could make Claude Code disconnect the passed server and connect the installation-scope one in its place.